**Finance asked me who actually produced the cost and quality figures in Anthropic's "Optimizing for cost and intelligence" guide, and which prices they reflect. What do I tell them?**

Tell them Anthropic produced the figures. The measurements are Anthropic-internal runs of each benchmark, except where the reference entry for a benchmark says otherwise. Costs are in US dollars, and unless a note says something different, they use the list prices that were in effect when that benchmark ran. A dollar amount from an August 2026 run therefore reflects list prices at that time. One noted exception is Claude Sonnet 5.5: its figures from the September 24, 2026, runs use the model's current cache-read price instead of its launch price. Read the reference for any number you plan to quote.